Tool search, combined with `defer_loading` on added tool definitions, held run cost steady as a catalog grew in Anthropic's August 19, 2026 test. The job was 20-issue triage on Claude Sonnet 5 with prompt caching on, at 7, 17, 52, 102, 252 or 502 tools. With the added definitions deferred, cost was $0.55 to $0.56 at every size. With all of them loaded, it climbed from $0.55 to $1.02, making tool search 45% cheaper at 502 tools. All runs got 15 to 18 of the 20 issues right. No run called a catalog tool.